**My Claude agent appends a lot of content in one turn, and the whole conversation keeps getting rewritten to cache. The shared history is byte-identical between requests. What gives?**

Count the positions that a single turn adds. Prompt caching on the Claude API has a 20-block lookback window for finding a previous cache entry. When one turn appends more than 20 positions, the earlier entry falls outside that window, and every such request writes the entire conversation again. You'll see `cache_creation_input_tokens` near the full conversation size.

Count carefully: consecutive `tool_use` blocks from parallel tool calls collapse into one position, as does a run of `tool_result` blocks. Diffing payloads shows nothing because no bytes changed, and cache diagnostics can't localize this either. Explicit `cache_control` breakpoints suit such turns better than automatic caching does.